**Building a revocation request in Claude Platform OAuth**

The revocation endpoint of Claude Platform OAuth, a Beta Service that might not be suitable for production use, takes a `POST` at `https://auth.claude.com/v1/oauth/revoke`. The body holds the app's client authentication parameters and exactly one target: `connection_id`, `user_profile_id`, or `token`. A `token_type_hint` parameter is accepted, but `auth.claude.com` ignores it. This JSON body ends one connection:

```json
{
  "client_id": "YOUR_CLIENT_ID",
  "client_assertion_type": "urn:ietf:params:oauth:client-assertion-type:jwt-bearer",
  "client_assertion": "JWT_FROM_YOUR_IDENTITY_PROVIDER",
  "connection_id": "ocon_01HV9Z"
}
```